**Annotated shell session: inspecting a Managed Agents session with `ant`**

Looking up, watching and retiring Claude Managed Agents sessions is operations work, usually done from a terminal rather than written into an application. The `ant` CLI groups these calls under `beta:sessions`.

```sh
# 1. Find the session
ant beta:sessions list --transform '{id,title,status,created_at}' --format jsonl

# 2. Fetch one record
ant beta:sessions retrieve --session-id "$SID"

# 3. Follow it live
ant beta:sessions:events stream --session-id "$SID" --format yaml

# 4. Retire it in one of two ways
ant beta:sessions archive --session-id "$SID"
ant beta:sessions delete --session-id "$SID"
```

*Step 1* trims each session to four fields (ID, title, status, creation time) and prints JSONL. Listing is paginated. Copy the ID you want into `SID`, since every later command selects its target through `--session-id`.

*Step 2* returns the session object. Expect `type` set to `"session"`, the unique `id`, a readable `title`, and the ISO 8601 strings `created_at`, `updated_at` and `archived_at`, the last of which is nullable. `environment_id` names the environment, `agent` holds the agent configuration, `resources` is an array of attached files, repos and memory stores, and `stats` carries timing statistics.

*Step 3* prints events as they happen. The browser alternative is the session's trace view in the Anthropic Console, `https://platform.claude.com/workspaces/{workspace}/agents/sessions/{session_id}`, with the API key's workspace filled in. Every session has one, and it shows messages and tool calls in real time.

*Step 4* has no way back. `archive` freezes the session as read-only, irreversibly, and `delete` removes it permanently.